Tool use and Claude Sonnet 3.5 shared the same platform coverage in their 2024 releases. Tool use exited beta on May 30, 2024, across the Claude API, Amazon Bedrock, and Vertex AI, and it needed no beta header from then on. Claude Sonnet 3.5 followed on June 20, 2024, when Anthropic made the model available across those same three platforms.